**Where does background documentation go in an Agent Skill?**

*My skill needs a long technical write-up, some form layouts, and notes for our finance and legal teams' topics. It feels wrong to cram all of that into the main file. Is there a normal place for it?*

Put it in `references/`, an optional directory in the Agent Skills format for additional documentation that agents read when they need it. The conventional files match your list closely:

* `REFERENCE.md` holds the detailed technical reference.
* `FORMS.md` holds form templates or structured data formats.
* Domain-specific files, such as `finance.md` or `legal.md`, cover one subject area each.

The directory and these file names are recommendations, and `SKILL.md` remains the only file that a skill is required to have.